While pairing with a colleague, Dmitri notices a shell alias that always starts Claude Code with `--dangerously-skip-permissions`. As head of infrastructure, he wants that flag unusable, and he would rather enforce a rule than send another reminder email.

Claude Enterprise admins can enforce this for Claude Code across the organization. The setting `permissions.disableBypassPermissionsMode: disable` disables the `--dangerously-skip-permissions` flag. Two related controls sit alongside it: `sandbox.enabled` forces Claude Code's sandbox mode, and `disableAutoMode: disable` turns off auto mode.

```
sandbox.enabled
permissions.disableBypassPermissionsMode: disable
disableAutoMode: disable
```

For the two disabling settings, the value is the word `disable`. Claude Console/API offers no native UI for any of the three, so a Console organization has to push them to developer machines with MDM (Jamf, Intune) or config management (Ansible, Puppet).